**Q: I commented a Claude Approvals command on a pull request and got a 😕 on it. What does that mean, and who is allowed to use these commands anyway?**

The 😕 reaction is Claude Approvals telling you that the command wasn't carried out in full.

Two conditions apply to the comment commands, which include `@claude approvals rerun`, `@claude approve`, and `@claude approvals resolve <ids>`. You must have write access to the repository, and you must post the command as a new comment on the pull request.

Each command also has its own placement rule. For example, `@claude approvals rerun` goes alone on the comment's first line, while `@claude approve` has to be the only text in the comment.